An auction house drafts catalog entries for antique clocks with Claude Opus 4.6. A branch that removes the fixed reasoning budget runs without errors, and the developer wants evidence, beyond "it didn't crash," before sending live consignments through it.

The branch moves from extended thinking (`budget_tokens`) to adaptive thinking (`thinking.type` of `"adaptive"` plus `output_config.effort`). Test it before any traffic moves: collect a sample of real requests, run them through the new settings on the Claude API, and set the results beside the earlier extended thinking ones. Three measures go in the comparison:

- The quality of the answers.
- Latency.
- The response field `usage.output_tokens_details.thinking_tokens`.

Note the `stop_reason` of each response during the same run. Where it is `max_tokens`, either raise `max_tokens` or lower the effort level.